**Surely the `ant` login only works for the CLI itself? I was about to create an API key just so my Python script could reach Claude.**

You can skip the key. Once you have run `ant auth login`, the Anthropic SDK picks up your credentials automatically, the same as the `ant` CLI does. With the Python SDK, the client needs no arguments:

```python
import anthropic

client = anthropic.Anthropic()
```

One exception applies. The automatic use of your sign-in holds only while the `ANTHROPIC_API_KEY` environment variable is not set. If that variable is present in the environment where the script runs, don't expect the SDK or the CLI to use your sign-in, so check for a leftover value first.